"Open in VS Code", "Open in Cursor" and similar actions were added for SSH sessions in the Code tab with Claude Desktop v1.15962.0 (2026-06-25). They appeared in five places: the file panel, file tree, plan panel, titlebar and sidebar. SSH sessions gained more in v1.17377.1 (2026-06-30), which added an integrated terminal pane and inline image previews in the transcript.